A yoga studio's PHP class-booking site uses Claude to answer schedule questions, and its monthly maintenance routine is a single refresh of all dependencies. The developer assumes the next run will bring in the Anthropic SDK release that uses Claude API version `2026-10-21`.

It won't, if the routine is `composer update` by itself, because that command stays within the version constraint the project already has. The release needed is version 1.0.0 of `anthropic-ai/sdk`, and this command upgrades to it:

```bash
composer require "anthropic-ai/sdk"
```

An Anthropic SDK sends the API version that was current when its major version was released, so this upgrade is what switches the site's requests to `2026-10-21`. The developer should fix any breaking changes that affect the site, make the edits the new SDK version needs, test, and release it all together.